Mei extracts order details from customer emails with the Claude API. Her prompt pleads "reply only in JSON," and she has written cleanup code for replies that arrive wrapped in prose.

Tool use offers a more direct route. The Claude documentation used in the Claude Cookbook guide "Retrieval augmented generation" (July 2, 2024) gave three points for getting JSON output this way:

1. Provide a single tool.
2. Set `tool_choice` to instruct the model to use that tool.
3. Write the tool's name and description from the model's perspective, because the model passes the input to the tool.

For Mei, that means defining one tool for recording an order, naming and describing it as an action the model performs with the details it found, and pointing `tool_choice` at it. This guidance comes from the documentation as it stood in July 2024.